The `thinking.display` value `"updates"` turns on visible progress updates in the Claude Messages API. Progress updates are Claude's short notes between tool calls. Three steps are needed on a supported model such as `claude-opus-5-5`: set the display value, send the beta `thinking-display-updates-2026-08-18`, and render each thinking block that contains text. With the Python SDK's `client.beta.messages.create`, the relevant arguments are:

```python
thinking={"type": "adaptive", "display": "updates"},
betas=["thinking-display-updates-2026-08-18"],
```